**A week of releases for cloud clients, models and Workspaces: Anthropic Python SDK 2.22.0 to 2.24.0**

Three consecutive releases of the Anthropic Python SDK in December 2026 touched the clients for Amazon Bedrock and Google Cloud, the list of models, and a Workspace storage setting.

The Bedrock work came first. On 2026-12-16, version 2.22.0 added support for token counting on the Bedrock client. It also added two caller types for Amazon Bedrock: IAM user and root user. A Python program that reaches Claude through the Bedrock client and wants token counts from it needs 2.22.0 or a later version.

Two days later, on 2026-12-18, version 2.23.0 widened the Workspace field `safeguards_storage` with the value `none`. That value stands for zero data retention, and code that reads the field should recognize it as a possible value.

Version 2.24.0 followed on 2026-12-21. It added two models, `claude-opus-5-6` and `claude-sonnet-5-6`. The changelog entry that named them also listed a new stop reason, `schema_enforcement_failed`, and thinking titles, which were marked as beta. Code that branches on the stop reason of a response has one more case to cover from this version on. Separately, 2.24.0 added support for Academy enrollments and made the Google Cloud client accept `webhook_key`.

In short, token counting on the Bedrock client dates from 2.22.0, `safeguards_storage` with `none` from 2.23.0, and `webhook_key` on the Google Cloud client from 2.24.0.